All outbound traffic at a shipping-label company passes through one proxy, including Claude API calls that tidy up addresses. A test request to `https://code.claude.com/docs` fails with `wrong curve`, which shows that this path can't handle the P-384 keys that Claude's certificates are changing to. The network admin changes the settings for connections that the proxy accepts from internal apps and plans to disable older options as cleanup. The test still fails.

On a proxy or gateway, the fix belongs on the outgoing connections, the ones the proxy makes toward Claude. Enable either TLS 1.3, which is recommended and which the Claude API will require in the future, or the P-384 curve, `secp384r1`, on that side.

The cleanup should be dropped. Keep the existing TLS versions and curves enabled, because turning them off can break connections.